A maker of laboratory microscopes caches its full hardware reference in the prompt and has Claude write lengthy operating procedures. The engineer expected one cache write per procedure, followed by reads. On procedures that paused and continued, the logs show a second write.

The procedures run on Resumable Messages (beta), where a resuming request continues a paused turn, together with prompt caching. Two situations can make a resuming request write to the cache again. In the first, a 5-minute cache expires while a long response is being generated, so the resuming request writes the prompt once more. In the second, the prompt has grown: earlier output can leave the last cache write outside the lookback window, which causes another write.

When estimating the cost of a long procedure, the engineer should allow for these extra cache writes instead of assuming that every resuming request only reads.